**Q: I've only ever made Datadog notebooks by hand. How would I create one programmatically, and later find it and read its contents?**

Create it with `POST /api/v1/notebooks`. The datadog-api skill in Anthropic's claude-tag-plugins repository shows a body with a `name`, an array of `cells` and a `time` setting:

```
{"data":{"type":"notebooks","attributes":{"name","cells":[...],"time":{"live_span":"1h"}}}}
```

To find it later, `GET /api/v1/notebooks` lists notebooks and accepts the params `author_handle`, `query`, `is_template`, `type`, `count` and `start`. Reading the contents takes `GET /api/v1/notebooks/{id}`, which returns one notebook with all of its cells.